`./scripts/mock` runs the mock API server on its own, according to the `CLAUDE.md` of anthropic-sdk-rust. It serves `scripts/mock-spec.json.gz` unless it is passed a spec path or URL, and the `--daemon` flag runs it in the background:

```
./scripts/mock --daemon
```

Where this script exists, `./scripts/test` starts a mock API server on port 4010. It doesn't do so if one is already up or if `TEST_API_BASE_URL` is set. The mock server needs Node.